Samir, a QA engineer, has several numbers in the bar at the bottom of Claude Code, and in plain text they blur together. He has been wrapping the important ones in asterisks.

Color is the better fix. A Claude Code status line script, the command whose printed output fills that bar, can emit ANSI escape codes, which are character sequences that set terminal colors. `\033[32m` is green, `\033[33m` is yellow, and `\033[0m` resets to the default. In Bash, Samir prints them with `echo -e`:

```bash
GREEN='\033[32m'
YELLOW='\033[33m'
RESET='\033[0m'
echo -e "${GREEN}+2${RESET}${YELLOW}~5${RESET}"
```

Node.js scripts write the same three codes with a different prefix:

```javascript
const GREEN = '\x1b[32m', YELLOW = '\x1b[33m', RESET = '\x1b[0m';
console.log(`${GREEN}+2${RESET}${YELLOW}~5${RESET}`);
```

Each colored piece ends with the reset code so that the following text returns to the default color.